`ANTHROPIC_WEBHOOK_SIGNING_KEY` holds the key for verifying webhook signatures in a Claude Managed Agents self-hosted sandbox setup. Its value has the format `whsec_...`. It applies when you use webhook-driven wake, in which a webhook triggers your worker. The SDK picks up this environment variable automatically when you call `client.beta.webhooks.unwrap()`, a method in the beta namespace, so setting the variable is enough to supply the key.